# How to Upload a Custom Claude Skill and Share It with Colleagues

A custom skill teaches Claude one of your own workflows. These steps add one to your account and then give colleagues access. The sharing part applies to Claude Team and Enterprise plans.

## Upload the skill

1. Put your skill folder into a ZIP file.
2. In Customize > Skills, click "+" and then "+ Create skill."
3. Choose "Upload a skill" and provide the ZIP.

Your skills list now includes the skill, with an on/off toggle. At this stage colleagues can't see it. Admins are able to see what it's called and its sharing status, but they have no view of its files.

## Confirm that sharing is allowed

An owner must have enabled at least one sharing toggle under Organization settings > Plugins & skills, on the "Policy" tab, or the "Share" button won't appear. Where custom roles are in use, the "Share skills with groups" capability must be enabled for your role too.

## Share it

1. Find your skill in Customize > Skills.
2. Open the three-dot menu (...) next to it and select "Share."
3. Pick the audience. For specific people, enter names or emails. On Enterprise plans only, you can instead pick an existing group, provided the "Share with groups" toggle is on.
4. Click "Share."

## What recipients see

Each recipient or group member finds the skill grayed out in their skills list until they enable it. Sharing with specific people also generates a link that opens the skill for anyone it's shared with, and your name is displayed as the owner.